**Why a newer Google Cloud organization rejects grants to Anthropic**

An IAM grant to an account outside your organization is refused when Google Cloud permits grants to members only. The setup file for Enterprise Frontier Safeguards (EFS, beta) customer-owned storage makes exactly such grants to Anthropic, so its apply stops, with a message like "One or more users named in the policy do not belong to a permitted customer." The setting responsible is domain-restricted sharing, the default for any organization whose creation date is May 3, 2024 or later. Allow the required accounts first, then apply.